A bond trader arrives early to get ready for the open, wades through messages from dealers, and later tries to work out why an order filled the way it did. He would like more of his attention free for the market itself. Anthropic's guide "The AI investment firm" describes the front-office trading and execution seat in these terms: Claude takes on pre-market prep, parsing dealer runs and fill forensics. Pricing, hedging and when to step in stay with the team. This reflects Anthropic's view in the guide that Claude can carry routine work while people keep decisions that need human input. The trader hands over the preparation, parsing and fill analysis, and he remains the one who prices, hedges and chooses when to intervene.